**Q: I keep seeing the word "ultrathink" in old discussions of Claude Code. Where did it come from, and what was it supposed to do?**

It dates from Claude Code 0.2.44. That release let users ask Claude to make a plan with thinking mode simply by saying a trigger phrase. The changelog entry named three of them: 'think', 'think harder' and 'ultrathink'. Its wording was "Ask Claude to make a plan with thinking mode: just say 'think' or 'think harder' or even 'ultrathink'".

Two later Claude Code releases touched the same mechanism. Version 0.2.102 improved the reliability of thinking triggering, and version 1.0.8 added support for triggering thinking in non-English languages.